**Q: Our tests follow a house style. Is there a sample Claude Code skill that shows Claude what our tests should look like?**

Yes. The claude-code-setup plugin in anthropics/claude-plugins-official includes a skill named claude-automation-recommender, and its skills reference has an example called `gen-test`. Its job is to generate tests for a file following project conventions. The skill keeps sample tests in an `examples/` folder:

```
.claude/skills/gen-test/
├── SKILL.md
└── examples/
    ├── unit-test.ts
    └── integration-test.ts
```

SKILL.md, the skill's main instruction file, links to both samples as the expected patterns:

```
- Unit tests: [examples/unit-test.ts](examples/unit-test.ts)
- Integration tests: [examples/integration-test.ts](examples/integration-test.ts)
```

The frontmatter sets `disable-model-invocation: true`, which means that a user can invoke the skill but Claude cannot trigger it on its own.